After his team updated Claude Code, platform engineer Kwame finds that every request routed through the company's model proxy fails with a server error. Waiting and resending changes nothing.

When `ANTHROPIC_BASE_URL` points Claude Code at an LLM gateway and every request fails with a 5xx error such as `API Error: 500 Internal server error`, the thing to check is support for tool search fields. By default, Claude Code sends `defer_loading` tool fields and `tool_reference` blocks, along with the `anthropic-beta` header that enables them. Kwame needs to confirm that both the gateway and its upstream accept them.

The version history can explain the timing. Before v2.1.304, tool search was off behind a gateway unless someone turned it on with `ENABLE_TOOL_SEARCH`. An update from an earlier version to v2.1.304 or later therefore changes what his gateway receives by default.